**Who chooses the zoom region**

The Claude Cookbook zoom-tool pattern leaves the decision about when and where to zoom to Claude. The developer supplies the image, the question and a tool that returns magnified crops, then lets the model call it as needed. The approach works because of its order: Claude views the full image first, identifies the regions that need closer inspection, and re-reads those regions magnified before answering.